To tailor its outputs to a person and to scope queries correctly, an LLM working with Common Room needs context about who is signed in. The partner-built Common Room plugin for Claude, found in Anthropic's knowledge-work-plugins repository, says this context comes from fetching one object when a session begins. That object stands for whichever user is currently authenticated, and Common Room calls it `Me`.